Ravi tried to give his spreadsheet agent a new charting function by overwriting its tool list with `set_messages_params()`, and the run stopped with `AnthropicError`.

The Anthropic Python SDK tool runner keeps its conversation in a message thread by default. Unless it was created with `thread=False`, the definitions sent cannot change during a run, and the runner raises that error. Changing `tools` this way has other drawbacks as well. It misses the prompt cache and gives the runner no new function tool to run: a call to a tool added this way, or taken out of `tools` this way, is answered "not found", while a tool given back as its definition still runs.

`add_tools()` and `remove_tools()` are the methods to use. Ravi creates the runner with `betas=["inline-tools-2026-09-15"]` and writes:

```py
runner.add_tools(make_chart)
```